**Tool search: what happens at discovery**

The tool search tool lets Claude discover deferred tools, which are tools using `defer_loading` that are kept out of the system-prompt prefix. At the moment of discovery, the Claude API loads the tool as a `tool_reference` block, appended inline in the conversation history. Nothing in the cached prefix changes, so prompt caching is preserved. Modifying tool definitions has the opposite outcome: it invalidates the tools, system and messages caches together.